# EU AI Act roles as the ai-governance-legal plugin explains them

Anthropic's ai-governance-legal plugin, part of the claude-for-legal repository, introduces six EU AI Act roles during its cold-start interview, the onboarding conversation that builds a team's practice profile. The interview skill's starting point is that role and risk tier attach to each AI system, not to the company as a whole. One company can therefore be the deployer of one system and the provider of another. For that reason the skill does not assign a single company-level role. It sets up a system inventory in which each system is assessed separately when the company's jurisdiction footprint includes the EU.

The two roles tied most directly to building and using AI are these. A *provider* develops an AI system, or has it developed, and places it on the EU market or puts it into service under its own name or trademark. A *deployer* uses an AI system under its own authority, other than for personal non-professional use. The skill notes that deployer is the most common role inside companies.

Three further roles sit along the supply chain. An *importer* brings a system into the EU from a provider established outside the EU. A *distributor* makes a system available on the EU market while being neither its provider nor its importer. An *authorized representative* is established in the EU and acts on behalf of a non-EU provider.

The sixth role links back to the first. A *product manufacturer* puts an AI system into a product under its own name or trademark, and the skill says it is treated as the provider for that product.

The skill walks through these definitions when the user is unsure which role applies.